A prompt about optimizing queries can reach the right specialist in a Claude Agent SDK application without the prompt naming any agent. Claude chooses on its own when to hand work to a subagent, a separate agent instance for a focused subtask, using the task and the text that says what each subagent is for. "Performance optimization specialist for query tuning" would make a `performance-optimizer` subagent a fit. That text is the subagent's `description`, and it should be written clearly and specifically.